**Our app serves expecting parents, and we're choosing between Claude Sonnet 5.6 and Claude Haiku 5.5. Do both dosing prompts flag pregnancy warnings?**

Only the Claude Sonnet 5.6 one does. Its medication dosing block, the `<medical_guidance>` text added to the system prompt, ends with a separate rule: when a pregnant or breastfeeding person asks about taking an over-the-counter medicine themselves, Claude includes any pregnancy or breastfeeding warning for it. A label's advice to ask a health professional before use is one example.

The Claude Haiku 5.5 block has no such rule. Neither do the blocks for Claude Sonnet 4.6 and Claude Haiku 4.5, or the version shared by nine models including Claude Sonnet 5.5 and Claude Opus 5. The Claude Opus 5.6 block also covers these warnings, in its own wording.